`CLAUDE_CODE_DISABLE_ULTRATHINK` turns off the `ultrathink` keyword in Claude Code. It was added in version 2.1.316, released on October 31, 2026. The same release changed how the keyword works in VS Code: `ultrathink` began to run its turn at `xhigh` effort and to show in a rainbow in the chat box, as in the terminal.